**Email thread: approving spend for a Claude eval**

*From Dana (budget owner):* Why do you need a pilot run to price this eval? We have months of production logs for the same Claude app. Take the median request and multiply.

*From Wei (engineer):* Estimates built that way are routinely wrong by 2-4×. Logs and dataset medians don't capture the mode flags the eval sets, the state of the cache, how many agentic turns each case takes, or retries. The pilot is a first run of the eval itself on M cases, and its recorded `usage` is the only input I'll use.

*Dana:* Then send me one number.

*Wei:* You'll get the number and the arithmetic behind it. I take the pilot's median input and output tokens, apply the model's $/MTok prices (dollars per million tokens) and get $C, the cost per case. The total is `N cases × R reps × $C`, where a rep is one repetition of a case. I'll also list M, the token range, low and high values for both $C and the total, and the expected minutes, so you can challenge any of them.

*Dana:* Can we leave caching out of it?

*Wei:* No, it's on the bill. Base input and output go at the listed rate. Cache writes cost 1.25× the input rate. Cache reads have their own price, which differs by model, so I'll use the one for our model.

*Dana:* And if you decide midweek that you need extra reps?

*Wei:* Then I come back to you. Your approval covers the N and R in the formula, and a change to either needs a fresh estimate. After the full run, I'll overwrite the projection with the measured cost everywhere it appears.